`tasks` is the one collection that survives a reconnect in the Claude Managed Agents (beta) TypeScript reference custom tool loop. It maps each step's key to an `AbortController`. `updateTasks()` consults it once after the full history is replayed and again after every streamed event, skipping any needed step that already has a task:

```typescript
for (const [key, start] of steps) {
  if (tasks.has(key)) continue;
  const task = new AbortController();
  tasks.set(key, task);
  // start(task.signal) follows
}
```

A step still in progress is therefore not started twice.